Claude Code closed the example dashboard refactor in Anthropic's article "Build responsive web layouts" (October 10, 2025) with two rounds of checking. The updated styles were first tested at viewport sizes of 320px and 512px to confirm that there was no horizontal overflow and that the layout responded correctly at each breakpoint. Claude Code then generated a Playwright test suite that validates responsive behavior across real device sizes: iPhone SE, iPhone 12, iPad, iPad Pro and Desktop. The suite's stated purpose was to prevent future regressions.